Hugo's nightly job re-syncs any plugin whose last-modified time has changed. It missed a change to who gets a plugin installed, and it fired once when nothing seemed different.

Both results match how `updated_at`, an RFC 3339 timestamp on the Plugin object, works in the Plugins API (Claude Enterprise organizations only). It moves when the served version, the one claude.ai gives members, changes. That includes pinning an unpinned Plugin to the version it already serves, which can explain the surprise run. It normally moves on a new version too. A version saved in claude.ai that waits for its content scan moves it when it becomes the served version, and not necessarily when it is stored.

Changes to installation settings or shares do not move it, so Hugo's job can't rely on this timestamp to detect those.